**Q: Can I paste a working Messages API cURL body straight into a call to Claude Models on Google Cloud (Google managed)?**

**A:** Almost. The two request formats are nearly identical, but there are two main differences to fix.

First, delete `model` from the body, because the Agent Platform endpoint URL names the model. Second, send the version as a body field called `anthropic_version`, not as a header. It takes `vertex-2023-10-16` or API version `2026-10-21`.

The edited body looks like this:

```json
{
  "anthropic_version": "vertex-2023-10-16",
  "max_tokens": 1024,
  "messages": [
    {"role": "user", "content": "Hey Claude!"}
  ]
}
```

These edits are for cURL requests. The Anthropic SDK handles both differences for you.